When one person belongs to two Claude Enterprise organizations, querying either organization yields identical preference text for that person. The reason is that "Instructions for Claude" and the Cowork "Global instructions" (Cowork is Claude's desktop agent) are stored at the account level. These two values are what the Compliance API returns from `GET /v1/compliance/organizations/{org_uuid}/user_preferences`, an endpoint that is in beta.